**Review: correcting a draft summary of Anthropic's website cookies**

*Draft line 1: "Anthropic has four cookie categories: necessary, preferences, analytics and marketing."*
There are three: Necessary, Analytics and Marketing. "Preferences" is a purpose inside the necessary category, which cannot be refused. The first-party preference cookies each last 1 year: `user-sidebar-visible-on-load` on claude.ai, `lastActiveOrg` and `console-sidebar-expanded` on anthropic.com and claude.ai, and `CH-prefers-color-scheme` on those two plus console.anthropic.com.

*Draft line 2: "`anthropic-consent-preferences` is a preference cookie."*
Despite its name, its listed purpose is security. It lasts 1 year on anthropic.com, claude.ai and claude.dev.

*Draft line 3: "Anthropic's first-party security cookies all last a year."*
Only `anthropic-consent-preferences` and `cai_touch` (claude.ai) do. `__ssid`, on anthropic.com and claude.ai, lasts 13 months, and `anthropic-device-id`, on claude.ai and console.anthropic.com, lasts 10 months. All four are necessary cookies.

*Draft line 4: "`_fbp` is on anthropic.com, so it is first party."*
The domain does not settle this. `_fbp` is Facebook's 90-day cookie, set on `.anthropic.com` and claude.ai alongside Facebook's `_fbc` (2 years), TikTok's `_ttclid` (90 days) and Reddit's 1-year `_rdt_uuid` and `_rdt_cid`. All marketing cookies on Anthropic websites are third-party targeted-marketing cookies, from Google, Facebook, Reddit, TikTok, Twitter and Microsoft.

*Draft line 5: "This list is final."*
Anthropic may update the cookie tables in its Privacy Center from time to time. The summary should say so and refer readers to Anthropic's Cookie Policy for how and why cookies are used.